PocketSmith Complete Access, the connector that gives Claude full access to a user's PocketSmith personal finance data, includes tools that modify that data. It has paired `create_` and `delete_` tools for accounts, attachments, categories, events, institutions and transactions; `create_transaction` and `delete_transaction` are one such pair. Three other data-changing tools on its Claude marketplace list are `create_category_rule`, `assign_transaction_attachment` and `delete_forecast_cache`.